When an MCP (Model Context Protocol) request arrives with task metadata in `_meta` and the party handling it has no task support for that request, the required behavior is to disregard the metadata and run the request as usual. A party that implements tasks, which wrap requests for polling and deferred results, is free to pick the request types it enables them for. Both rules come from the task support and handling requirements in SEP-1686 (Tasks), a proposal from 2025-10-20 kept as a historical record of the experimental feature in the `2025-11-25` specification.